**Our users never type a prompt. Should we still create Claude user profiles for them?**

Claude runs behind the scenes in our product, and I can't tell whether any of this applies.

**Answer:** Ask first. If your end users, the people outside your company who use your product or service, cannot direct or prompt the model, talk to your Anthropic account team before you create any user profiles. A user profile is the Claude Platform record that lets Anthropic tell one customer's requests apart from other traffic under your organization.

The account team is also the place to go if Anthropic hasn't told you that your platform needs profiles, or if you're unsure about one part of your product. Without an account team, ask [Anthropic support](https://support.claude.com/en/articles/9015913-how-to-get-support).